From Claude Code v2.1.353 onward, one key in the permission settings group has no effect at all: `skipAutoPermissionPrompt`. You may come across it in `~/.claude/settings.json` or in an organization's managed settings, the two places it is scoped to. On those versions, do not rely on it to change any prompt, since Claude Code does nothing with it.